**What a session delete doesn't reach**

A session delete in self-hosted Claude Managed Agents removes the session and its history from your database, but it doesn't reach copies held elsewhere. Examples are database backups, exported logs and traces, and whatever the agent wrote to a memory store. On Kubernetes, the session's `/workspace` volume can also stay after the delete.